**Sign-in works, but `pip install` fails**

A data analyst on a managed laptop signs in to Claude Desktop on 3P (third-party) without trouble, yet a `pip install` that Claude runs in a task cannot reach the internet. The help desk assumes one program means one network path.

Three parts of Claude Desktop on 3P make most of its network connections, and they do not all resolve the proxy the same way:

- **The app** is the Claude Desktop window itself.
- **The agent** is the Claude Code engine that the app runs for every session in the Claude and Code tabs.
- **The sandboxed shell** is the isolated environment where commands that the agent runs in a task execute, such as `curl`, `pip` and `npm`.

Sign-in belongs to the app, while the failing `pip` command runs in the sandboxed shell. The help desk should therefore check how the shell gets its proxy.